Claude Code 2.1.75 changed who receives the 1M context window for Opus 4.6. From that release, Max, Team, and Enterprise plans get the 1M window by default. Before 2.1.75, using Opus 4.6 with 1M of context required extra usage. Claude Code is Anthropic's agentic coding tool, which runs in the terminal and works through natural language commands.